It is the morning after a product launch, and an e-commerce manager sees that yesterday's numbers look far lower than expected. She can't tell whether sales collapsed, whether tracking broke, or whether the data simply hasn't finished arriving. GA4 Skills by Automations.app, a Claude marketplace plugin for Google Analytics 4 (GA4), includes the ga4-freshness-realtime-triage skill for such moments. As Automations.app describes it, the skill handles GA4 realtime monitoring, daily/intraday data freshness, delayed processing and attribution revisions. It separates three situations: unavailable data, provisional figures and verified incidents. With that distinction, she can tell whether she is looking at missing numbers, numbers that may still change, or a confirmed problem before she raises an alarm with her team.